**The `Authorization: Bearer` header in MCP**

`Authorization: Bearer <access-token>` is the header through which a Model Context Protocol (MCP) client presents its OAuth access token to a protected MCP server. The MCP authorization specification, version 2026-07-28, covers HTTP-based transports and says token handling MUST conform to OAuth 2.1 Section 5, "Resource Requests". The client MUST attach the header to every HTTP request it sends to the server, and access tokens MUST NOT appear in the URI query string.

```
Authorization: Bearer <access-token>
```